Asking nobody does not license an overnight run to decide for the plant whether two spellings mean the same part. Where plan and output disagree, the row stays, its variance is marked provisional, both spellings are printed verbatim, and the matching rule is listed as "proposed, awaiting approval" for the reader to accept or reject. An approval survives the nightly rebuild of the dataset through the profile's `### Approved normalizations` list, whose entries are applied unchanged. The `morning-plant-pulse` skill of the Claude for Manufacturing plugin sets out this behaviour.